Where to put a hard gate for code review is a choice, and Anthropic's security team put its own at the test/CI (continuous integration) stage of the development cycle. Some Anthropic customers harden an earlier step instead, which Deputy CISO Jason Clinton, writing on July 21, 2026, said is also effective. They do this by integrating the `/security-review` command with a `PreToolUse` hook.